`get_company_summary_from_identifiers` is the tool that Step 4 of the funding-digest skill tells Claude to call. The skill belongs to S&P Global's partner-built plugin in the anthropics/financial-services repository and builds a one-slide PowerPoint digest of recent funding rounds. Claude makes the call for any company involved in a significant deal, meaning a large round or a notable valuation shift, and receives a brief description of that company to add context to the narrative.

```
get_company_summary_from_identifiers(identifiers=[notable_companies])
```